**Q: We list an external plugin that only contains skills and has no `plugin.json`. I assume the `validate-plugins` action won't fail it just for the missing manifest, provided the entry is `strict:false`?**

That's correct. Step 30 (cli-external) of the `validate-plugins` action in anthropics/claude-plugins-community clones each external plugin at its pinned SHA. For a `strict:false` (skills-only) entry with no `plugin.json`, it synthesizes a minimal manifest that mirrors how the marketplace loads such entries and validates that manifest, instead of failing because one is missing.

Entries that do ship a `plugin.json` are handled differently. Step 30 runs `claude plugin validate` against the real file, exactly as strictly as the CLI does, so extra keys fail validation.